**`vodChannelActions` (Zoom Events API)**

`vodChannelActions` is the Zoom Events API operation for performing actions on a Video On-Demand (VOD) channel. It is a POST request to the `actions` path beneath a channel, which is identified by its hub ID and channel ID. The Events reference in the partner-built Zoom plugin for Claude summarizes it as "VOD channel actions" and places it among nine Video On-Demand operations.

```
POST /zoom_events/hubs/{hubId}/vod_channels/{channelId}/actions
```